A good name for a Python MCP (Model Context Protocol) server says which service or API it integrates, can be inferred easily from the task description, stays general instead of naming particular features, and leaves out dates and version numbers. `stripe_mcp`, `jira_mcp` and `github_mcp` all fit. Each is written in lowercase with an underscore, matching the required pattern `{service}_mcp` that Anthropic's mcp-builder skill sets out in its Python MCP Server Implementation Guide.